**Worked example: one A4 scan on Claude's two resolution tiers**

A developer sends a scanned form to the Claude API and asks for pixel bounding boxes around its fields. The page is A4 at 130 DPI, which is 1075×1520 pixels. The returned positions refer to the image Claude processes, meaning the scan after any resize to the model's native resolution, so the first job is to work out that size.

*Step 1: compute the visual token cost.* Claude charges `⌈width / 28⌉ × ⌈height / 28⌉` visual tokens. In Python:

```python
import math


def count_image_tokens(width: int, height: int) -> int:
    return math.ceil(width / 28) * math.ceil(height / 28)


count_image_tokens(1075, 1520)  # 39 × 55 = 2145
```

*Step 2: check a standard-tier model.* Both sides are below the 1,568 px edge limit, yet 2,145 tokens is more than the 1,568-token budget. Claude shrinks the scan to 924×1307. Missing this kind of token-driven resize causes more misaligned coordinates than any other mistake.

*Step 3: check a high-resolution-tier model.* Its budget is 4,784 tokens, so 2,145 fits and no resize happens. The boxes map straight onto the 1075×1520 original.

*Step 4: make the standard-tier result usable.* One option is to resize the scan to 924×1307 before uploading, so the coordinates match the developer's copy one-to-one. The other is to keep the original and rescale what comes back:

```python
x_original = x * 1075 / 924
y_original = y * 1520 / 1307
```